Reusing a container lets the Claude API's code execution tool maintain state across requests. Take `container.id` from one response and pass it to the requests that follow. Files are maintained this way. Python variables are maintained as well when programmatic tool calling is used, the feature where Claude composes tool calls into a script that runs in the container. Containers persist for 30 days.